A product manager has an afternoon to see how a document-to-wiki pipeline works, while a colleague in research wants to try it on as many filings as possible. The knowledge-wiki quickstart in anthropics/claude-quickstarts offers four corpus tiers besides its default, `core`:

| Tier | Documents | Purpose |
|---|---|---|
| `quickstart` | 8 short deal-window filings | a first look at the mechanics |
| `mini` | 26 smaller deal-window filings | more documents, less text than core |
| `standard` | 37 filings | the larger room |
| `full` | all 42 deal-window filings | every filing in the deal window |

The manager picks `quickstart` and the colleague picks `full`, which leaves out core's FY2022 annual report. No cost figure was recorded for these four tiers; the notebook prints an estimate before the build and stops if it is over budget.